The inventory-planner skill in Anthropic's Small Business plugin tells Claude to read the shared voice profile before writing a vendor email. The skill's reference file `po_drafting.md` gives the profile's relative path as:

```
../../../shared/voice-profile.md
```

The reason is that vendor emails go out under the owner's name to people the owner has real relationships with, and a message that sounds like software damages those relationships.